**Identifying a response from the beta Claude Messages API**

Applications that store or look up responses from `POST /v1/messages` need a unique identifier, and it arrives as the string `id`. One caution applies to code that stores or validates the value: IDs may change in both length and format over time. The kind of object is given by the neighboring `type` field, which for Messages never differs from `"message"`. The object carrying both fields is called `BetaMessage`.